# How to raise the budget of a paused Managed Agents session in Python

Use these steps when a Claude Managed Agents session (beta, header `managed-agents-2026-04-01`) has gone idle with `stop_reason` `budget_reached` and you want it to carry on under a cap. The cap is the budget's `max_list_cost`. It is compared with list cost, the session's consumption priced at public list rates.

**1. Read what the session has consumed.** Look at `usage.list_cost` on the session object. Start from this number rather than the previous `max_list_cost`, because consumed cost usually ends up a fraction beyond the old cap.

**2. Pick a value at least one cent above it.** The reported figure is rounded, so the exact cost that the platform checks against can be slightly higher. The new cap has to be strictly greater than consumed list cost. If it isn't, the update fails with a 400 error:

```
budget.max_list_cost must be greater than the session's consumed list cost
```

**3. Send the update.** With the Python SDK:

```python
updated_session = client.beta.sessions.update(
    session.id,
    budget={
        "type": "limit",
        "max_list_cost": {"amount": "500", "currency": "USD"},
    },
)
print(updated_session.budget.max_list_cost.amount)  # 500
```

`amount` is a string holding US cents, so this call sets a $5 cap, not $500.

**4. Let the work resume.** An accepted update restarts whatever the budget paused, with no extra event from you. If the budget had paused any workflow runs, each one emits `workflow_run.status_running`. Runs that an interrupt paused are not covered by this automatic restart.

The same call also lowers a cap. A new `max_list_cost` may sit above or below the current one, provided that it still exceeds what the session has consumed.